**Q: A colleague told me to update our Claude SSO certificate, but our connection is OpenID Connect and I don't know which certificate they mean.**

OpenID Connect connections don't use a certificate, so there isn't one to update. What you replace is the client secret: under "Manage SSO" in the **Authentication** section, swap the expired client secret for the new one from your Identity Provider.

Your colleague's advice fits SAML single sign-on (SSO) connections. For those, you click "Manage SSO," find the **Metadata configuration** section, click "Edit," and update the certificate information.

With either type, save and click "Test sign-in." The settings are at claude.ai/admin-settings/organization for Team and Enterprise plans and platform.claude.com/settings/identity for Claude Console.